**Q: I work across several repos in one Claude Code session. Which ones does `/diff` cover?**

For the `diff` mod, a session has the repository it started in plus those of folders added with `/add-dir` or `--add-dir`. Claude Code does not count a folder as added when the session can already reach it.

A session that started in no repository also has those below its folder: the ones where Claude edited files, then any right inside that folder, unless it is your home folder.

With more than one repository, the pane shows a tab for each at its top, or a menu where there are too many. A click switches repositories, and so do the left and right arrows while the pane has the keyboard.